Picture a team whose first evals on a new Claude project miss the target while effort is still at its `medium` default. If the team began, as suggested for most workloads, on Claude Opus 5.6, it can rerun the evals at higher effort. Results that remain short at that point are the signal to use Claude Fable 5.2, which is also the direct pick for demanding reasoning and long-horizon agentic work. For both models, organizations on zero data retention need to review the data retention requirements ahead of the decision.